**Tier limits as inputs to coordinate conversion**

The edge and token limits used in coordinate-conversion code have to be those of the model that handled the Claude API request. Claude 4.7 and later models use 2576 px and 4784 visual tokens; all other models use 1568 px and 1568 visual tokens. These limits determine the resized dimensions, and the resized dimensions are the divisor when scaling points back to the original image. Values from the wrong tier shift every coordinate, and nothing raises an error to reveal the mistake.